Matching a customer against an old file and marking them much later can fail on Claude Platform. If Anthropic retired that version of its zero data retention (ZDR) eligibility list in the meantime, the user profile update comes back with a `400` error. The fix has two parts. Check the end customer against the newest version of the list, then send the mark with that version's `elst_` ID in `eligibility_list_id`.